**Docker keeps telling me "permission denied" while I'm setting things up for Nextflow. Does Anthropic's bio-research plugin have a fix for this?**

It does. "Docker permission denied" is one of the common issues in the installation guide of the plugin's nextflow-development skill, and the fix is to add your user to the `docker` group:

```bash
sudo usermod -aG docker $USER
# Log out and back in
```

`$USER` stands for your own account name. The fix has two parts, the command and then logging out and back in. The same command and logout step also appear at the end of the guide's Docker setup for Linux.